**I've run PagerDuty for years and was looking over the Claude connector's tools. It looks like escalation policies get a browse tool but no manage tool. Am I reading that correctly?**

Yes. The Claude marketplace listing for the PagerDuty connector includes `browse_escalation_policies` with no manage counterpart. Escalation policies are one of four areas listed that way, and the other three are users, change events and activity. The unpaired tools are:

- `browse_escalation_policies`
- `browse_users`
- `browse_change_events`
- `browse_activity`

Every other area in the connector's tool list has both kinds. Incidents, for example, have `browse_incidents` alongside `manage_incidents`, and schedules have `browse_schedules` alongside `manage_schedules`.